**`results.jsonl`, `errors.jsonl` and computed numbers**

`results.jsonl` and `errors.jsonl`, along with `_state.json` (for the split and the best variant) and `vN/change.*`, are the files from which a hand-written hillclimb results page in the `claude-api` skill's tooling computes its numbers. No figure is typed in. Means are taken as the report builder takes them: first per case, over reps (repeated runs) whose status is ok, then across cases. Following that method keeps the page consistent with `report.html`.